Rosalind leads a small team that maintains an iPhone app for a tutoring service, and the app embeds live video lessons. Bug reports have piled up, and she wants a short checklist to sort them before assigning work.

The Zoom plugin, a Claude plugin for planning, building, and debugging Zoom integrations, contains such a list. It lives under `partner-built` in Anthropic's `knowledge-work-plugins` GitHub repository, and its Meeting SDK material for iOS includes a troubleshooting guide titled "iOS Common Issues." The guide covers four problem areas: join or start failing with a generic error, delegate callbacks that are missing or late, audio route or interruption issues, and upgrade regressions. Rosalind can match each report to one of the four and hand the engineer the checks listed under it. The file is at `partner-built/zoom-plugin/skills/meeting-sdk/ios/troubleshooting/common-issues.md`.